# Troubleshooting: Claude Tag and a newly added Vercel connector

Claude Tag is where people mention `@Claude` in channel threads. An admin adds the Vercel connector so that Claude can reach Vercel. The entries below cover questions that come up right after setup.

**"I can't tell whether the connector is live."**
Go to a channel where the connector is on and open a new thread. Ask:

```text
@Claude what can you access from this channel?
```

A live connector shows up as Vercel in the list of what Claude can access. Both conditions matter for this test: the channel must have the connector on, and the thread should be new.

**"It works in new threads, but not in the one we started earlier."**
Threads differ by age. A new thread picks up the connector without any prompting. In a thread that already existed, ask Claude to use the service by name, for example by telling it to use Vercel.

**"Vercel is connected. Is anything else needed for Claude to call the API?"**
Check for the Vercel plugin from Anthropic's plugin marketplace. The connector is meant to be paired with this plugin so that Claude knows how to call the Vercel API. An admin adds it on the **Skills and plugins** tab of the Claude Tag admin settings, separately from the connector.

**"I'm not sure what the form wanted."**
The Vercel connect form has two fields. **Claude's access token** takes the access token created in Vercel. **Allowed websites** comes preset to `api.vercel.com`.